**My skill synced from claude.ai references `${CLAUDE_PROJECT_DIR}`, and in VS Code Claude seems to have received that exact string rather than a path. Did I mistype it?**

The spelling you have is right, and this is something that can happen with synced skills. In a Claude Code terminal or VS Code session, several parts of a skill synced from your claude.ai account can reach Claude as literal text:

- `!` command lines
- `@` file references
- the `${CLAUDE_PROJECT_DIR}` placeholder
- the `${CLAUDE_SESSION_ID}` placeholder

So a synced skill used in those two kinds of session can't count on these items always being run, resolved, or substituted before Claude sees the body.